**Where advanced Claude Code hook patterns are documented**

A plugin author who wants to layer validation in stages, run a hook only under certain conditions, pass state between hooks, read per-project settings, give a prompt hook session context, cut hook latency or coordinate several events can find all of these patterns in one document. That document is titled "Advanced Hook Use Cases". It ships with the plugin-dev toolkit's hook-development skill, at `plugins/plugin-dev/skills/hook-development/references/advanced.md` in Anthropic's GitHub repository anthropics/claude-plugins-official.